**Q: My understanding is that MCP tunnel credentials only need rotating after an incident. We've had none, so nothing to do?**

That understanding covers half of it. For MCP tunnels on Claude Platform, currently a research preview, rotation has two triggers:

- **A regular schedule**, even when everything looks healthy.
- **Suspected compromise**, in which case you rotate immediately.

Two credentials are involved: the server certificate and the tunnel token. Both belong in the scheduled rotation, so a quiet history doesn't excuse either of them.

If you come to believe the tunnel token, TLS keys or proxy host has been compromised, there is also a full breach-response procedure, which includes stopping the stack, archiving the tunnel and re-provisioning a fresh one. Claude Enterprise has its own steps for tracking expiry dates.